Guests at a hotel text a concierge bot that sends the same 50,000-token guide to local restaurants and amenities with every question. The developer wants the platform to keep that guide ready for reuse and needs to know what storing it costs.

Prompt caching fits, and storing content is billed as a cache write. Claude Haiku 5.5 prices writes by cache duration and by prompt length, per million tokens (MTok):

| Cache write | Prompts up to 100,000 tokens | Prompts over 100,000 tokens |
| :-- | :-- | :-- |
| 5-minute | $0.125 | $0.625 |
| 1-hour | $0.20 | $1 |

With the total prompt under 100,000 tokens, writing the guide once costs $0.00625 for the 5-minute cache or $0.01 for the 1-hour cache. If the prompt grows past 100,000 tokens, both write rates become five times higher. Cache reads have their own price.